**Q: I'm new to the Zoom plugin for Claude. Does it have anything on moving my app to a newer Zoom SDK?**

Yes. The partner-built Zoom plugin in Anthropic's knowledge-work-plugins GitHub repository includes a reference file called the SDK Upgrade Guide, at `skills/general/references/sdk-upgrade-guide.md`. It explains Zoom's version policy and the procedures for upgrading two Zoom software development kits, the Meeting SDK and the Video SDK. For customer upgrades that go from an older version to the latest one, the guide sends you to a companion file, `sdk-upgrade-workflow.md`. That file holds a version-by-version migration workflow built on the changelog and RSS. The Zoom plugin as a whole helps with planning, building and debugging Zoom integrations.